Claude Code learns that the HIPAA configuration, an organization setting on Claude Enterprise plans, is turned on through an organization policy, and it needs network access to a specific host for that policy. The same host handles Claude API requests and telemetry. An administrator writing proxy and firewall rules should open this host in full, over HTTPS on port 443. Its name is `api.anthropic.com`.